Consider a user in a Claude for Government tenant who opens Claude Desktop during the selected date range but never gets an answer from Claude. Opening the app is usage, so on the beta **Analytics** page of the tenant admin portal this person is included in **Members with usage**, the count of users with any usage in the range. Only users whom Claude answered at least once in the range are included in the other count, **Active users**.